A brand manager argues with his company's lawyer over a tagline. His position is simple: the copy never states anything false, so there is nothing to prove. The lawyer replies that readers will walk away believing something the words only hint at.

The marketing-claims-review skill in the product-legal plugin of Anthropic's claude-for-legal repository has a category for this dispute. Implied claims are those not stated outright but inferred by a reasonable reader. According to the skill, implied claims often carry the same substantiation burden as express ones, meaning the company may need the same evidence it would need had it said the thing directly. The word "often" matters: the skill does not state a universal rule and says to research how implied claims are treated under the advertising regime that applies to the copy.